**Limiting `view` output in the memory tool**

The `view` command of Claude's memory tool is how Claude reads from `/memories`, and your handler produces the result because the tool is client-side. For large files, consider capping how many characters `view` returns. The rest of the file remains reachable: Claude can page through it with `view_range`. This output cap is an optional safeguard on the Claude API that complements tracking file sizes and limiting how large a file may grow.